**Q: For a Claude Code self-hosted environment, which inbound ports do I open so Anthropic can push sessions to our hosts?**

None for Anthropic, which never connects into your network. Traffic to Anthropic is outbound HTTPS to `api.anthropic.com`. It covers queue polling (how a runner, the program that executes sessions on your hosts, finds work), the session's event stream, and, by default, model inference. Sessions can also reach a short list of further hosts, given in the network requirements for self-hosted environments, so include those in your outbound planning.

Internal services are reached from inside your network, and so is your git host when it is internal. Self-hosted environments are in public beta on Team and Enterprise plans.